# Comparison: One Agent or Several

The table summarizes how Anthropic contrasts the two designs in its January 23, 2026 article "Building multi-agent systems: When and how to use them".

| Aspect | Single-agent system | Multi-agent system |
|---|---|---|
| Structure | One LLM, one context window, all the tools | Work split across several agents with separate contexts |
| Trade-off | Can accomplish far more than many developers expect, if well designed and given appropriate tools | Adds capacity, but costs more tokens and coordination |
| Support example | Holds 2000+ tokens of irrelevant order history | Main agent receives a 50-100 token summary |
| Search | Covers a smaller information space | Showed substantial accuracy improvements, according to Anthropic |

**The support row** refers to an illustrative customer support agent that needs order history while diagnosing a technical issue. Alone, it reasons with the whole history in view, and the irrelevant material dilutes attention and lowers response quality. With a separate order lookup agent processing the full history, only a summary reaches the main agent.

**The search row** refers to the multi-agent research system that Anthropic's research team documented. A lead agent analyzes the query and spawns subagents to investigate different facets in parallel. Each searches independently and returns distilled findings, and Anthropic credits the accuracy gain to exploring larger information spaces.

**What weighs against splitting** is overhead. Anthropic warns that every extra agent can fail, needs its own prompts maintained and can behave unexpectedly. It observed teams that assigned planning, execution, review and iteration to different agents lose context at every handoff, with coordination consuming more tokens than execution. Anthropic therefore makes the case for starting with a single agent.